**Our service has more than one OpenTelemetry tracer provider. Can I control which one the Anthropic SDK sends spans to?**

Yes. A tracer provider creates spans and passes them to an exporter, and by default the Anthropic SDK uses the one that your application registered. To select a different one, set the `tracer_provider` option in code. In Python, with `provider` as the one you want:

```python
client = Anthropic(open_telemetry={"tracer_provider": provider})
```

TypeScript, Java and PHP use `tracerProvider`, Go uses `option.WithTracerProvider()`, and Rust uses `OpenTelemetry::tracer_provider()`. In C# the equivalent is `AddSource("com.anthropic.sdk.csharp*")`. Passing `open_telemetry` overrides the `ANTHROPIC_OPEN_TELEMETRY*` environment variables, so add any other settings you need alongside it.